**Review notes: revising a board deck in Claude Slides**

These notes review how a colleague revised a deck in Claude Slides, the feature that builds and edits decks beside a conversation with Claude.

**The request was too vague.** He typed, "Make the dense slide easier to read." Requests in the conversation should say which slides they mean, by number or title, and Claude is designed to change only those. A better version reads: "Slide 4 is a wall of text. Turn it into a chart and one takeaway line."

**A slide was deleted that should have been skipped.** He removed a backup slide because he did not plan to show it. Skip slide would have left it out of the presentation and the download while keeping it in the deck. The slide thumbnails are also where slides are added, reordered or duplicated.

**A chart was assumed to be live.** Claude drew the revenue chart from a spreadsheet he had named. The numbers later changed, and he expected the slide to follow. A Claude Slides chart shows the data from when Claude built it, so he has to ask Claude to update it.

**Time was spent hunting for a Save button.** There is none, because changes save as they are made.

**Only one editing route was used.** He sent everything through the conversation, which suits changes to several slides, their order, or the look of the whole deck. A deck can also be edited by hand or changed through a comment left for Claude.